If all 300 entries in a 300-entry litigation timeline were marked as key, the marking would distinguish nothing, and the timeline would in effect be untagged. For that reason the highest tag, 🔴 Key, is meant only for events that would genuinely move a factfinder, and a doubtful event drops to 🟡 Relevant. This warning against over-tagging is written into the instructions that Claude follows in `/chronology`, the skill for building case timelines in the litigation-legal plugin of Anthropic's claude-for-legal repository.